`uv sync --all-extras` is the first setup command for the MongoDB Atlas cookbook for Claude Managed Agents, and it is run from the repo root. The second command copies the example environment file to `.env`:

```
uv sync --all-extras
cp .env.example .env
```

After that, add `MONGO_URI`, the Atlas SRV connection string, to `.env`. Anthropic auth goes there too if it is not already configured.